Shorter responses from Claude are obtained by asking for them in the prompt. Picture a developer who displays output from Claude Fable 5.2 in a small panel and finds the engaging replies too long for the space. Stating the target length in the instructions guides the model toward it. This approach is called prompt engineering, and it is what Anthropic recommends to developers who prefer briefer output from current Claude models.